A health journalist writing about diagnostics companies that work with AI vendors wants to know which test one of them was counting on during an outbreak, and which strain that test picks up. The testimonial about Cepheid, a Danaher company, on Anthropic's Claude for Life Science Teams page gives both details: "For the current Ebola outbreak, we're relying on our Xpert Hemorrhagic Fever test which detects the Ebola Bundibugyo strain." The word "current" refers to the outbreak under way when the testimonial was given. The test is Cepheid's Xpert Hemorrhagic Fever test, and the strain named is Ebola Bundibugyo. The role the same testimonial gives Claude is helping Cepheid's assay development team draft and refine regulatory documentation for diagnostics in development.